**Delete File on Claude Platform on AWS**

Delete File on Claude Platform on AWS is called at a regional `api.aws` host, and the request is signed with AWS SigV4 through curl's `--aws-sigv4` option. The access key ID and secret go in `--user`, the session token goes in `x-amz-security-token`, and the `anthropic-workspace-id` header names the workspace.

```bash
curl https://aws-external-anthropic.$AWS_REGION.api.aws/v1/files/$FILE_ID \
    -X DELETE \
    -H 'anthropic-version: 2026-10-21' \
    --aws-sigv4 "aws:amz:$AWS_REGION:aws-external-anthropic" \
    --user "$AWS_ACCESS_KEY_ID:$AWS_SECRET_ACCESS_KEY" \
    -H "x-amz-security-token: $AWS_SESSION_TOKEN" \
    -H "anthropic-workspace-id: $ANTHROPIC_AWS_WORKSPACE_ID"
```